Standing instructions for a coding agent, such as a request for clean and well-documented code, belong in the agent's definition next to its name, model and tools. The Claude Managed Agents (beta) quickstart puts them in the `system` argument and picks `claude-opus-5-6` as the model. Reading `agent.id` and `agent.version` afterward gives the identifier and version of what the Python SDK's `client.beta.agents.create` produced.

```python
from anthropic import Anthropic

client = Anthropic()
agent = client.beta.agents.create(
    name="Coding Assistant",
    model="claude-opus-5-6",
    system="You are a helpful coding assistant. Write clean, well-documented code.",
    tools=[{
        "type": "agent_toolset_20260401",
        "configs": [
            {"name": "web_search", "enabled": False},
            {"name": "web_fetch", "enabled": False},
        ],
    }],
)
print(agent.id, agent.version)
```